Before changing `claude-opus-5-5` to `claude-fable-5-2`, find out which data retention terms your organization or workspace operates under. Claude Fable 5.2 needs data retained for 30 days, and the only exception is express authorization from Anthropic. Without either one, all Claude API requests to the model fail with a 400 `invalid_request_error`. Turning on 30-day retention for a workspace, or contacting your Anthropic account team, should come ahead of the switch. The arrangement that triggers this failure is Legacy ZDR, short for legacy zero data retention.